**Offline access** is a setting on an app's **Permissions** tab, and in signing in with Claude (Beta Service) it affects refreshes. While it is off, a refresh can fail with `invalid_client`, the same error that a failed client assertion produces. If you find the setting off, turn it back on. Any refresh tokens that were still valid then work again.